**A formatter run that touched the whole codebase**

Hugo applied a new code formatter to an old Java project and opened one pull request with several thousand changed files. The automated review step that his team's rules depend on came back without a usable answer.

Claude Approvals can evaluate a pull request with thousands of changed files, but a classifier, such as `claude/code_review`, whose result a rule's condition reads, can then return `incomplete`. Splitting the pull request is the way to get an answer from the classifier.

A larger change can hit a harder limit. Under an enforced policy, one without `mode: observe`, a pull request with too many changed files for Approvals to list shows the **Claude Approvals** check as **Action required**, titled **Change too large to evaluate**. The fix is the same: Hugo splits the pull request.